A retail data engineer, Hiro, wants an agent to analyze one spreadsheet stored in S3. His first idea is to attach the whole folder it sits in, along with hundreds of unrelated files.

Managed Agents on Amazon Bedrock (beta) has a resource type for a single file. An `s3_object` resource is one S3 object copied into the session's sandbox, whereas an `s3_mount` resource mounts an S3 folder. For one spreadsheet, `s3_object` fits.

In the session returned by Create Session (`POST /anthropic/v1/sessions`), the entry in `resources` is a `BetaManagedAgentsS3ObjectResource` with `"type": "s3_object"`. Its `mount_path` is the full path of the copied file in the sandbox, and its `s3_uri` names the object with any `{session_id}` template filled in. It also returns `id`, `region`, `description`, `instructions`, `created_at` and `updated_at`; `description` and `instructions` are null if unset. A failed copy is reported through `session.error` events.